Editors of a community newsletter tool fill in a config file, and under "how hard should Claude try" they have typed `7`, `maximum` and `normal`. The developer needs the real list in order to validate the field. On the Claude API this setting is `output_config.effort`, and it accepts five named values: `low`, `medium`, `high`, `xhigh` and `max`. A TypeScript union type keeps other entries out:

```typescript
type Effort = "low" | "medium" | "high" | "xhigh" | "max";
const effort: Effort = "high";

const response = await client.messages.create({
  model: "claude-opus-5-6",
  max_tokens: 16000,
  output_config: { effort },
  messages: [{ role: "user", content: "Tighten this lead paragraph: ..." }],
});
```

When the field is blank, the default applies: `medium` on Claude Opus 5.6, Claude Sonnet 5.6 and Claude Opus 5.5, and `high` on Claude Opus 5.